The result of a bucket's latest check is worth reading, but it can miss an outage. In the Enterprise Frontier Safeguards (EFS) beta, a customer-owned bucket may stop working while its result still says it passed, so fresh objects under `slab/` are what to monitor. A check that didn't pass appears in the Claude Console as **Failed last check**. In the Admin API, for an External Storage record in the `available` or `active` status, the same outcome is `false` in `status.healthy`.